**Q: Can someone give me a concrete example of what people use MCP tunnels for? I learn better from a real case than from a definition.**

Picture an internal knowledge base with a Model Context Protocol (MCP) server in front of it, where that server is private to your network. You want Claude to search the knowledge base, but the server has no public endpoint to connect to. An MCP tunnel supplies the missing path, so Claude can run those searches through the private server. The connections start inside your network, and no inbound firewall rules are needed.

This works in Claude Enterprise, where tunnels are available, and on Claude Platform, where they are in research preview and you must request access.